Marisol's Rust client connects to a weather server without complaint, yet it always ends up on the older handshake, and the server cannot offer the list-shaped result description for its `get_alerts` tool. Her connection code calls rmcp's `serve` method.

That call is the cause. In rmcp, the Rust crate for the Model Context Protocol (MCP), `serve` alone performs only the legacy `initialize` handshake. Under it a server cannot offer features of the `2026-07-28` revision, such as an `outputSchema` (the JSON Schema a tool declares for its structured results) whose root is an array. Marisol should call `serve_with_lifecycle` on her `ClientConfig` with `ClientLifecycleMode::Auto`:

```rust
let session = config
    .serve_with_lifecycle(
        process,
        ClientLifecycleMode::Auto {
            preferred_versions: vec![ProtocolVersion::V_2026_07_28],
            legacy_version: Some(ProtocolVersion::V_2025_11_25),
        },
    )
    .await?;
```

`Auto` probes `server/discover` for `2026-07-28` and keeps the `2025-11-25` handshake as its fallback.